To keep the verdict on a support ticket apart from the thinking behind it, the answer can be placed in its own short block:

```
<classification>
<category>Your chosen category goes here</category>
<reasoning>A concise summary of your reasoning for choosing this category</reasoning>
</classification>
```

Before writing that block, the model works through the ticket inside `classification_analysis` tags. There it quotes the ticket's most relevant parts, relates each category to the ticket, argues for and against every category, and ranks the top 3 most likely ones. This reason-then-answer layout comes from the ticket-classification sample prompt on Anthropic's customer support solutions page.